While reviewing a teammate's pull request, Andre sees code that attaches something to an existing piece of work on the Claude API and later changes and removes it. He wants to confirm that each call uses the right method and path.

The code is handling session resources, which the Claude API beta nests under a session. Two operations act on the collection and three act on a single resource:

```
POST   /v1/sessions/{session_id}/resources                 Add Session Resource
GET    /v1/sessions/{session_id}/resources                 List Session Resources
GET    /v1/sessions/{session_id}/resources/{resource_id}   Get Session Resource
POST   /v1/sessions/{session_id}/resources/{resource_id}   Update Session Resource
DELETE /v1/sessions/{session_id}/resources/{resource_id}   Delete Session Resource
```

Here `{session_id}` identifies the session and `{resource_id}` identifies one resource within it. Andre checks the `POST` calls most closely, because adding and updating share that method. A `POST` to the path ending in `/resources` adds a resource, and a `POST` to the path ending in the resource's ID updates that resource.